Updating a Bundle's domain entry or credential so that it grants less access still counts as an adding request when the Claude Tag API (beta, Claude Enterprise organizations only) applies its organization restrictions. Deleting the entry or credential falls outside those restrictions, with the caveat that a `403` is possible for organizations using a customer-managed encryption key (CMEK). For a replacement of the repository or plugin list, the restrictions look at the effect: either something is added, or items are only removed.